The chat-not-found error of the Claude Compliance API is a 404 `not_found_error` that quotes the requested ID:

```text
Chat conversation not found: 'claude_chat_01H5CWunD7RpVJ5bHa8RCkja'
```

An earlier Compliance API call might have hard-deleted the chat, the organization's retention policy might have removed it, or it might belong to an organization that the calling key cannot read. Check the ID against a recent `claude_chat_created` or `claude_chat_viewed` activity. A recent activity combined with a read that still fails means that the chat was hard-deleted or lies outside the key's scope.